While Claude grinds through a database migration, Mei remembers a typo-ridden README she promised to fix today. She also wonders whether a completely different migration strategy would be cleaner, but she doesn't want to re-explain the schema from scratch.

The Claude Code VS Code extension handles these two wishes in different ways. For the unrelated README task, she opens the Command Palette (`Cmd+Shift+P` on Mac, `Ctrl+Shift+P` on Windows/Linux) and runs **Claude Code: Open in New Tab** or **Claude Code: Open in New Window**. That gives her another conversation running in parallel.

For the alternative strategy, she needs the same history. She waits until Claude finishes responding in the migration conversation, then types this in the prompt box:

```text
/fork
```

She can now pursue the second approach with the earlier discussion already in place.